**Decision guide: Claude Sonnet 5.5 or Claude Fable 5.1 for coding work**

Anthropic's Claude Platform page lists Claude Sonnet 5.5 at $2 / MTok for input and $10 / MTok for output, and Claude Fable 5.1 at $10 / MTok and $50 / MTok, where MTok means one million tokens. Three customer testimonials on the page bear on choosing between them for software. They come from separate tests, each reported by the customer.

**If the work is long sessions on extensive code,** Epic's account of Sonnet 5.5 is the relevant one. In Epic's early testing, the model managed tens of thousands of lines of code for gameplay system architecture and handled multi-hour tasks. Epic also said it "kept responses snappy" and delivered with less prescriptive prompting.

**If cost has kept a workload on Opus,** consider the reasoning of the customer behind Devin. It announced, "We're moving our Opus 5 traffic in Devin to Claude Fable 5.1 on launch day." In its testing, Fable 5.1 matched or edged out Fable 5 at a lower cost per task. The customer said the new cache read pricing finally made a Fable-class model economical for workloads it had kept on Opus, with code review first. A cache read is the reuse of prompt content stored through prompt caching, and for Fable 5.1 it is listed at $0.25 / MTok.

**If the task is generating a creative application,** the Canva Code testimonial applies. There, the customer said, Fable 5.1 built a rhythm game with real music and on-beat gameplay matched to the level it generated. No other model that customer tested delivered this.